**What fields go in Claude's web search tool definition?**

*Messages API. Quick rundown of what I can put on the tool object, please.*

Start with a versioned `type`, such as `web_search_20250305`, and `"name": "web_search"`. Four optional parameters can then shape the searches:

- `max_uses` limits the number of searches.
- `allowed_domains` includes results only from the domains you list.
- `blocked_domains` keeps results from the listed domains out.
- `user_location` localizes the results.

Pick one of the two domain lists, because they can't be combined. A definition with an allow list looks like this:

```json
{
  "type": "web_search_20250305",
  "name": "web_search",
  "max_uses": 5,
  "allowed_domains": ["example.com", "trusteddomain.org"],
  "user_location": {
    "type": "approximate",
    "city": "San Francisco",
    "region": "California",
    "country": "US",
    "timezone": "America/Los_Angeles"
  }
}
```

The object goes in the request's `tools` array.